**I've got half-finished edits and some new files lying around. Can I run a Claude Security scan now and ask for fixes afterward?**

Clean up first if you want those fixes. To get patches later from a Claude Security plugin scan in Claude Code, start the scan from a clean working tree.

You have two ways to get there. One is to commit all your changes along with your untracked files. The other is to stash everything from your shell:

```bash
git stash -u
```

Keep the work stashed until the scan ends. Your new, untracked files count too, so they also have to be committed or stashed.